**Q: How do I wipe a Claude Code project's history? And does that include the screenshots I pasted in?**

From your shell, run:

```bash
claude purge
```

This removes the project's transcripts, prompt history, and related state. It does not remove your screenshots. Images and large text that you pasted survive the purge and stay until the retention sweep, Claude Code's cleanup process, deletes them based on age.

If you don't want to wait for the sweep, delete two things yourself: the `~/.claude/paste-cache/` directory, and the `images/` folder of each session, which sits under Claude Code's temp directory.